Friday is payday at a small bike shop, and the owner also needs to decide what to reorder before spring. He has staff hours in a spreadsheet and has linked no outside tools yet.

Two skills in Anthropic's Small Business plugin cover these jobs, and the plugin's connector map lists what each needs. The connected path of `payroll-prep` requires Gusto or QuickBooks Payroll. It can optionally use a ledger with a write path, meaning accounting software it can write to, for the journal post. Without a connector, it turns a timesheet upload into a validated run sheet. The connected path of `inventory-planner` requires Shopify or Square, with Calendar, NetSuite and QuickBooks as optional additions, and its fallback is a sales and stock CSV. The owner can upload his timesheet and a sales and stock export today, since the fallbacks are always available.